On step 21 of a computer use loop, an agent that returns one screenshot per step and resends its history has 21 images in its Claude API request, although the newest turn contributed just one. All of them now fall under a tighter dimension limit. Images at most 3,000 px in both width and height avoid the problem on every platform, as does a total of no more than 20 image and document blocks. The cause is how the 20-image threshold is counted: earlier-turn images and `tool_result` images are included.